`sesn_` is the prefix on Claude Managed Agents (beta) session IDs, as in `"sesn_011CZxAbc123Def456"`. Three methods under `client.beta.sessions` in the TypeScript SDK take such an ID: `retrieve` gets the session's details, `delete` deletes it and `archive` archives it. The fourth management method, `list`, can be called with no arguments at all.

```typescript
const id = "sesn_011CZxAbc123Def456";

const session = await client.beta.sessions.retrieve(id);
const sessions = await client.beta.sessions.list();
await client.beta.sessions.archive(id);
// or: await client.beta.sessions.delete(id);
```